To keep safety data out of one big pile, a developer at a restaurant menu-planning service has started scripting a new Claude workspace for each of its sixty restaurant groups. The service intends to hold the storage bucket for all of them.

Sixty workspaces aren't needed. Enterprise Frontier Safeguards (EFS) is switched on for a workspace, and from then on it applies to every request in that workspace. One such workspace can carry requests from many customers. What separates them is the user profile ID on each request; a user profile is an API record that lets Anthropic tell one customer's or application's requests from the rest. Because EFS covers the whole workspace, customers who aren't eligible go through a separate workspace with EFS off. The service needs Anthropic's approval to offer EFS, which is in beta.